For a bakery chain's internal wiki, a developer drew a flowchart with two branches, yes and no. It describes what happens once Anthropic answers the application made through the vendor of the chain's Claude-based inventory assistant.

The chart needs four branches. After a decision on an Enterprise Frontier Safeguards (EFS, in beta) application, its page in Anthropic's Verification Portal shows one of these:

- **Approved**, with **Finish setup**: proceed to setup.
- **You're approved**, with **Set up organizations**: the EFS terms aren't open to the company. The data retention exemption remains possible where Legacy zero data retention applies. For EFS, click **Contact support**.
- **Setup isn't open for this organization yet**: approved, but this organization can't accept the terms. Click **Contact support**.
- **Not eligible yet**: not approved, or the approval ended. If the page says when reapplying is possible, wait and click **Apply again**. Otherwise, click **Contact support**.